`itemClass: Address::class` tells the Claude PHP SDK which model describes the elements of an array property. For structured outputs (Claude responses matching a JSON schema), the named class must be a `StructuredOutputModel` of its own. Adding `minItems: 1` in the same `#[Constrained]` attribute requires at least one element; that argument takes only 0 or 1.

```php
class Address implements StructuredOutputModel { use StructuredOutputModelTrait; public string $street; }

class Profile implements StructuredOutputModel
{
    use StructuredOutputModelTrait;

    #[Constrained(itemClass: Address::class, minItems: 1)]
    public array $addresses;
}
```